The name `system_:` ends in an underscore on purpose: the Anthropic Ruby SDK spells its system prompt parameter this way so that it does not shadow Ruby's `Kernel#system`. On `client.messages.create`, the value is an array of text blocks. Each block may be written as an ordinary Ruby hash, which the SDK accepts through its `OrHash` type alias.

```ruby
message = client.messages.create(
  model: :"claude-opus-5-6",
  max_tokens: 16000,
  system_: [{ type: "text", text: "Answer as a geography tutor." }],
  messages: [{ role: "user", content: "What is the capital of France?" }]
)
```